**Is there something in the Claude marketplace that lets Claude work with my Brave browser?**

Yes. The Claude marketplace on claude.com lists an extension called Brave (AppleScript), and its one-line summary reads "Control Brave Browser tabs, windows, and navigation." Once added to Claude, the extension lets Claude interact with Brave Browser in four areas that the listing names: tab management, navigation, page content reading and browser automation. In practice that covers jobs such as seeing which tabs are open, moving between them, opening a web address and reading what a page says. The listing has an "Add to Claude" button for adding the extension.